**Q: My speed-to-lead digest shows a draft proposing Thursday at 9:00. That doesn't mean the meeting is booked yet, correct? And how do I get the drafts out?**

A: Correct. In the speed-to-lead skill from Anthropic's Small Business plugin, the digest is the summary of a scheduled run, and nothing in it is described as answered or booked until the business owner has approved it. A proposed time in the ✎ section is only a draft waiting for you.

You approve a batch by saying "send the qualified ones" or "send all." In the skill's worked example, five drafts are waiting. The first phrase sends the first three, which propose meeting times, and the second also covers the unclear and out-of-scope drafts.